`file` is the catch-all value of `Attachment.kind` in hillclimb state schema v2 (`state.json` for the claude-api skill's eval reports). It covers docx, pptx and anything else that lacks a kind of its own among `image`, `svg`, `html`, `pdf`, `json`, `text`, `code` and `url`. The report shows a `file` attachment as a download/open chip, and a `url` attachment looks the same way.

```json
{ "kind": "file", "ref": "inputs/deck.pptx" }
```